**Q: Claude Code on Google Cloud's Agent Platform hangs since updating. No config change on my side. Cause?**

Check your quota for the 5.6 models. Claude Code 2.1.354 (December 21, 2026) changed Opus and Sonnet to Opus 5.6 and Sonnet 5.6 on Google Cloud's Agent Platform and in most Amazon Bedrock regions. With no quota for those models, requests fail or hang. The remedy is to set both environment variables, `ANTHROPIC_DEFAULT_OPUS_MODEL` and `ANTHROPIC_DEFAULT_SONNET_MODEL`, to models you can use.

Three other providers were treated differently in that release. Claude Platform on AWS, Claude Models on Google Cloud (Anthropic managed) and Amazon Bedrock (Mantle) were changed to switch to an older Opus or Sonnet when your account lacks the new one.